Developers on the Claude API, Claude Platform on AWS, Claude Models on Google Cloud (Anthropic managed), or Amazon Bedrock can have several agents cooperate within one session, and on each of those platforms the capability is a beta. On Amazon Bedrock, `coordinator` is the only multiagent type accepted. The value `managed-agents-2026-04-01` is the beta header that goes with this capability, which is named multiagent orchestration and belongs to Claude Managed Agents.